Two clients, two house styles: a copywriter named Dev writes playful text for a toy shop and restrained text for an architecture firm. When he put the playful-tone rule in his general Claude settings, it leaked into the architecture work as well.

Project instructions solve this in Claude Cowork. They are standing rules that apply only inside one Project, and they sit on top of the user's Instructions for Claude, which apply to every task. Dev opens the toy shop Project's page, goes to Instructions, and writes the playful-tone rule there. He does the same on the architecture Project's page with its own tone. Rules that hold for both clients, such as his preferred formatting, stay in Instructions for Claude and continue to apply inside each Project.